Jonas keeps a long-running conversation about a database migration inside a project, and a recurring job adds progress to it. He expected the job to handle approvals the way his other cloud jobs do, but this one acts differently.

His other jobs are Claude Code cloud scheduled tasks (research preview) whose runs start new sessions on Anthropic's cloud. Those sessions begin in auto mode when it is available, with a classifier model allowing or blocking actions. In a project, though, a run can continue an existing thread instead of starting a new session. Such a run keeps whatever permission mode the thread is in at the time.

So the mode of Jonas's migration thread at the moment of the run determines how approvals work. If a permission prompt is waiting in that thread, he needs to answer it to unblock the thread.